**The enablement steps I found are specific to Claude Opus 5.6. What if the model I want on Google managed Claude is a different Covered Model?**

Covered Models are a group that includes Claude Opus 5.6. On Claude Models on Google Cloud (Google managed), they require 30-day data retention unless you qualify to use them with zero data retention. Your account team is the one to ask about qualifying.

For a Covered Model other than Claude Opus 5.6, open its page from "Anthropic's Claude on Google Cloud models" in Google Cloud's documentation and follow the steps there to enable it. Claude Opus 5.6 meets the requirement through data sharing, a setting that gives Anthropic access to your prompts to that model and its responses.